`status`, as it appears on a `request completed` line written by `mcp-proxy` (the proxy in a Claude Enterprise MCP tunnel's stack), carries the response from your organization's own MCP server. Read it on the line whose `request_host` is the connector's hostname. During a test tool call, `200` or `202` means the tunnel works, `401` before the member signs in is normal, and any other value for the call means you should find where the request failed.